TheySaid, a usability testing plugin for Claude, covers follow-up work as well as launching tests. Users can check the status of a test, explore its results and themes, compare across projects, and dig into individual responses. According to its Claude marketplace listing, each of these four activities is done "without ever leaving the conversation".